Customers who do not yet qualify for zero data retention in a product built on Claude can still use Claude's most capable models there, under the default data retention policy. A company that isn't eligible, or whose customers aren't, can register interest or speak with its account team, while eligible companies will receive a notification with setup instructions. Both the company and its customers must be eligible for the company to offer EFS ZDR, Anthropic's Enterprise Frontier Safeguards zero data retention.